Why can an agent's `web_fetch` or `web_search` calls reach hosts that nobody listed on the environment? In Claude Managed Agents, the environment confines those two tools under a single networking mode, and the remaining choices leave them unrestricted. To hold the web tools to a known set of hosts through the environment, a developer writes those hosts into `allowed_hosts` and sets `networking` to `limited`.